**Q: My understanding is that most of my email will end up with a reply pre-written by the Small Business plugin's inbox-manager, and I just okay it. Correct?**

That matches the design. In Anthropic's Small Business plugin, the inbox-manager skill has a bucket called "Drafted" for emails whose reply is already written and waiting for the owner's yes, and its triage rules say most mail lands there. Typical contents are routine customer questions, back-and-forth about scheduling, supplier confirmations, and asks the owner has answered a dozen times before. The rules describe the owner's job on this bucket as "to skim and approve, not to think."